Every spring, a garden-supply retailer rewrites descriptions for its whole seed catalog. The developer's script sends each item through one highly capable Claude model, paying that model's rate for pages of repetitive text, though only the overall plan needs much judgment.

A common multimodel pattern on Claude Platform fits this shape: an orchestrator with workers. The orchestrator directs the job and delegates the bulk work to lower-cost workers. Since the descriptions make up most of the tokens, most tokens are then billed at the lower rate.

For the catalog, the frontier model would set the style and divide the items, and workers would write the entries. Claude Haiku 5.5 lists subagent tasks and high-volume intelligent processing among its example uses, so it's a candidate worker to test. Implementation options and measured examples are in "Optimizing for cost and intelligence".